A person who meant to sign out of a website but closed the panel first, or hit the time limit, has left Claude signed in as them in that chat or task. The remedy is to select "Take control" once more and sign out of the site and any account used for the sign-in. That option appears only while a page is open. This recovery step is for the cloud browser, Claude's beta browser on Anthropic's servers, gradually reaching Pro, Max, and Ultra.